**I need a huge output from Claude, so I should stream, but I really don't want to write event handlers. Any shortcut in Python?**

Let the SDK read the stream. When you have no need to process events as they come in, the Anthropic SDK can consume them all and return the complete `Message` object. In the Python SDK, the method is `get_final_message()`:

```python
client = anthropic.Anthropic()

with client.messages.stream(
    max_tokens=128000,
    messages=[{"role": "user", "content": "Write a detailed analysis..."}],
    model="claude-sonnet-5",
) as stream:
    message = stream.get_final_message()

print(next(block.text for block in message.content if block.type == "text"))
```

The `message` you get is identical to the result of a non-streaming Claude API call, so code that reads `message.content` works the same way. The last line prints the first text block.